**`upstream.allowed_ips` replaces the default list**

`upstream.allowed_ips` sets the address ranges that a Claude Enterprise MCP tunnel's proxy allows its routes to point to. By default, those are the RFC 1918 private ranges. When a route, such as one to an OAuth authorization server, targets an address outside the allowed ranges, add the narrowest range that covers it. Your list takes the place of the default rather than extending it, so write in the ranges that your other servers use as well.